A consultant building a support demo for a car rental client wants to let the client compare answers from more than one model, and perhaps add another option later. She needs to find where the choices are defined.

The Claude Customer Support Agent, a quickstart in Anthropic's anthropics/claude-quickstarts repository, supports multiple Claude models. The available ones are defined in the `models` array, of type `Model[]`, in `ChatArea.tsx`. The README shows two entries:

```typescript
const models: Model[] = [
  { id: "claude-haiku-4-5-20251001", name: "Claude Haiku 4.5" },
  { id: "claude-sonnet-4-6", name: "Claude Sonnet 4.6" },
  // Add more models as needed
];
```

Each entry pairs a model ID with a name, so Claude Haiku 4.5 and Claude Sonnet 4.6 are the two listed choices. To offer a further model, she adds another entry with its own `id` and `name` to the same array.